A database administrator is writing a Python command-line helper that drafts migration plans. She wants it to print a digest of the model's reasoning along with the plan, each under its own label.

Summarized adaptive thinking in the Claude API does this. Adaptive thinking lets Claude determine when and how much to think, and `display: "summarized"` fills each `thinking` block with a summary. With the Anthropic Python SDK and Claude Opus 5.6, the request and loop are:

```python
import anthropic

client = anthropic.Anthropic()

response = client.messages.create(
    model="claude-opus-5-6",
    max_tokens=16000,
    thinking={"type": "adaptive", "display": "summarized"},
    messages=[
        {
            "role": "user",
            "content": "Plan a no-downtime move of a 2 TB orders table.",
        }
    ],
)

for block in response.content:
    match block.type:
        case "thinking":
            print(f"\nThinking summary: {block.thinking}")
        case "text":
            print(f"\nResponse: {block.text}")
```

The loop reads `block.thinking` from `"thinking"` blocks and `block.text` from `"text"` blocks. Setting `display` matters, because Claude Opus 5.6 leaves the `thinking` field empty by default.